# How to test an MCP Python SDK server over HTTP with Claude Code

Before hosting an MCP server, try the Streamable HTTP transport, in which apps connect to the server at a URL, on your own computer.

**1. Change the line that starts the server.** No other edit is needed for a local test:

```python
if __name__ == "__main__":
    mcp.run(transport="streamable-http")
```

**2. Start the server and leave it running.**

```bash
python path/to/server.py
```

Wait for the line that signals it is ready:

```plaintext
INFO:     Uvicorn running on http://127.0.0.1:8000 (Press CTRL+C to quit)
```

**3. Work out the URL.** Take the address in that line and append `/mcp`, the SDK's default path. The address 127.0.0.1 is your own computer, also called localhost, and 8000 is the SDK's default port, which gives `http://localhost:8000/mcp`. Only programs on this computer can reach that URL, so the test exposes the server to nobody else.

**4. Register the server with Claude Code.** The first terminal is occupied by the server, so open a second one:

```bash
claude mcp add --transport http rooms-http \
  http://localhost:8000/mcp
```

The `--transport http` option tells Claude Code that this server uses Streamable HTTP. The name `rooms-http` is yours to choose; here it differs from `rooms`, the name of an existing stdio (standard input and output) version.

**5. Check the connection** with `claude mcp list`. A working setup prints:

```plaintext
rooms-http: http://localhost:8000/mcp (HTTP) - ✔ Connected
```

A URL entered without `/mcp` produces "✘ Failed to connect — MCP endpoint not found" and a prompt to check the URL in your MCP config. After the check reports Connected, start Claude Code in the second terminal and ask for something the server's tools handle.